**Who reads an exported `ANTHROPIC_CUSTOM_HEADERS`**

An exported `ANTHROPIC_CUSTOM_HEADERS` reaches beyond `ant`, the Claude API's CLI. The variable lists custom HTTP headers for the CLI's requests (latest version of `ant` required), but once it is exported, other programs in the same terminal that read it send those headers too. Claude Code is one such program, and so are programs that use the SDK.